Diego has typed every name and URL into the Canvas form that will connect his university's Canvas LMS to Claude for Education, and his cursor is over the save button. A teammate asks whether he touched the privacy option further along in the form. He had skipped it.

That option is part of creating the Developer Key for the Claude LTI, the LTI 1.3 integration between Claude for Education and Canvas. Under **Additional Settings**, the Canvas administrator toggles **Privacy Level** to **Public**. The step comes right after entering the key's name, description and URLs, and before choosing Placements. Diego sets Privacy Level to Public, moves on to Placements, clicks "Save," and toggles the key's state to On.